The Zoom plugin's `zoom-mcp` skill documents one execution path for Zoom MCP (Model Context Protocol) tool use: a Zoom General app with user-level OAuth. It pairs this with a warning about the alternative: "Do not rely on Server-to-Server OAuth as a supported MCP auth model here." The warning applies to MCP use within this partner-built plugin for Claude, which is kept in anthropics/knowledge-work-plugins.